**Two content part types that Claude's OpenAI SDK layer rejects**

`input_audio` and `file` are content part types that the Claude API's OpenAI SDK compatibility layer does not accept, since audio inputs and file inputs are unsupported there. Including either one in a request from an official OpenAI SDK results in a 400 error. This differs from most other unsupported fields, which the layer ignores without reporting an error.